When Claude Code generates, refactors, or reviews code, a team may want its own coding standards applied to the work. The Qodo Skills plugin supplies a skill for this: it retrieves the team's standards from the Qodo API and applies them during code generation, refactoring, and review tasks. The name of that skill is `get-qodo-rules`.